A valid settings file should not cause an interruption. When Claude finds `.claude/settings.json` in place with deny rules covering the migration's expensive commands, it carries on without comment, even if the human adapted the template following `templates/settings.README.md` or made a dissolve edit at a gate. For a file already present, a question to the human is warranted only when there are no deny rules at all or when the human's approval of the contents is unclear. The Claude Code Migration Kit sets this out in its translation kickoff prompt (04).